Lena's Go app catches every declined request and resends it to a second model with a loop she wrote herself. She deploys through more than one API provider and wants to retire that loop.

Fallbacks cover this need. Version 1.49.0 of the Anthropic Go SDK (anthropic-sdk-go), released on 2026-06-09, added the models `claude-mythos-5` and `claude-fable-5` with support for server-side fallbacks on refusal. Not every API provider supports server-side fallbacks, so the same release added a client-side fallbacks middleware for the providers that do not.

Version 1.61.0 (2026-07-24) extended both sides: it expanded the client-side fallback credit token types and added a default option for server-side fallbacks. Lena needs 1.49.0 for the basics and 1.61.0 or later for those extensions, using the middleware only where her provider lacks server-side support.